Before a web app can be built to run inside Zoom, work is needed in the Zoom Marketplace and on the developer's side. In the Marketplace, the app is set to the "Zoom App" type and its domain goes on the domain allowlist. The developer also needs OAuth credentials (Client ID and Secret) with Zoom Apps scopes, a web application for which Node.js with Express is recommended, Node.js 18+ for the backend server, and ngrok or an HTTPS tunnel for local development. This checklist comes from the partner-built Zoom plugin's `zoom-apps-sdk` skill.